Overnight, a batch job at a translation agency failed while sending documents to Anthropic. The log that Oluwaseun opens in the morning says only "400", because his code recorded the status and threw the body away.

The detail he wants is in that body. Upload File (`POST /v1/files`), a beta Files method of the Claude API, reports its method-specific error codes in the nested field `error.details.error_code` of the response. A code such as `storage_quota_exceeded` appears there. All five of the method's specific codes share HTTP status 400, so the status alone cannot tell them apart.

Oluwaseun changes the job to parse the response and log `error.details.error_code` beside the status. He also keeps a fallback branch, since this endpoint, like any Claude API method, can return the general HTTP errors as well.